A team that wants its dashboards checked on a schedule, and each incoming alert looked into when it lands, can hand both jobs to Claude in Slack. Slack content alone isn't enough for this. Claude has to be able to reach a monitoring service, with Datadog, Sentry, and PagerDuty as examples. Once such a monitoring connection is in place, the Team or Enterprise organization has what the Claude Tag use case called "Watch monitors and alerts" requires.